A backend developer named Tomás has finished his Google sign-in, received `roles/claude.user`, and exported his project and workspace variables. Now he wants the smallest possible test that everything is wired up.

On Claude Models on Google Cloud (Anthropic managed), one Python request does it. After `pip install -U "anthropic[google_cloud]"`, he saves this as `first_reply.py`:

```python
from anthropic import AnthropicGoogleCloud

client = AnthropicGoogleCloud()
message = client.messages.create(
    model="claude-opus-5-5",
    max_tokens=1024,
    messages=[{
        "role": "user",
        "content": "Hello, Claude",
    }],
)
print(message)
```

The constructor takes no credentials here, because the `AnthropicGoogleCloud` client resolves his Google credentials itself. He runs `python first_reply.py` in the terminal where he set `ANTHROPIC_GOOGLE_CLOUD_PROJECT` and `ANTHROPIC_GOOGLE_CLOUD_WORKSPACE_ID`. The whole message object prints, and the reply from `claude-opus-5-5` is in its `content`. The request is billed through Google Cloud Marketplace.